**I'm only upgrading the code under `src/` to `anthropic` 1.x. The files at the repo root are out of bounds for that PR, correct?**

The dependency files at the root belong in it. An upgrade of the Anthropic Python SDK covers the project's manifests and lockfiles along with its source, and root-level ones count whenever any code beneath them is being upgraded. The files to look for are:

- `pyproject.toml`
- `requirements*.txt`
- `setup.py` and `setup.cfg`
- `Pipfile`
- `uv.lock`
- `poetry.lock`

These hold the `anthropic` pins that have to change, and a manifest may also declare a Python 3.9 floor that 1.x no longer allows. Tell your reviewers up front that these files are included, even though the code changes stay inside `src/`.